**All I really wanted was to stop Claude Code from pushing to git, so I denied `Bash`. On my Windows machine that killed every shell. Is there a narrower way?**

Yes. Use a scoped rule, meaning one that names particular commands in parentheses. Replace the bare `Bash` deny entry with something like the following, in the same settings file or flag where the entry is now:

```text
Bash(git push *)
```

Claude then keeps the Bash tool and only the matching commands are blocked. The bare entry removed the whole tool, which on Windows with Git Bash installed takes the PowerShell tool down with it.

Scoping the rule doesn't bring PowerShell back, though. That tool stays off until you also set `CLAUDE_CODE_USE_POWERSHELL_TOOL=1` or add a scoped `PowerShell` permission rule.